The mandatory components of the Model Context Protocol (MCP) specification 2026-07-28 are the base protocol (core JSON-RPC message types), versioning, and the message patterns (including request and response, multi round-trip requests, and subscribe and notify). Every implementation MUST support these three. The remaining components, namely authorization, server features, client features and utilities, MAY be implemented depending on what the application needs. This modular design lets an implementation support exactly the features it requires.